When a clinical trial departs from its written procedures, from its inclusion or exclusion criteria for participants, or from good clinical practice (GCP), that departure has a single name in the protocols drafted by Anthropic's clinical-trial-protocol skill: a protocol deviation. The skill, part of the anthropics/life-sciences repository on GitHub, words the term broadly enough to cover any such departure, and then sorts deviations into major and minor classes.